To trim cloud spending, an operations engineer for a podcast-transcript summarizer lists buckets that no workspace points at anymore. One of them served a Claude workspace until last month, and he plans to empty it and revoke outside access.

He should first look at the bucket's status in the Claude Console. With Enterprise Frontier Safeguards (EFS, in beta), a customer-owned bucket shows **Draining** when a workspace used it earlier and none uses it now. For a **Draining** bucket, on Amazon S3 or Google Cloud Storage, he has to keep the bucket and keep Anthropic's access to it.

The label also won't warn him if he breaks something. Anthropic checks **Draining** buckets once a day, but a **Draining** bucket that fails the check remains **Draining** and doesn't switch to **Failed last check**.